**Worked example: reading a Claude for Office error paste**

An admin's user sees "Connection failed" in the Claude for Office add-in and presses **Copy error details**. The debug command of Anthropic's claude-for-msft-365-install plugin tells Claude to start from this paste whenever one exists. It has this shape:

```
Claude for Office connection failed (<Provider>)
Build: <sha>

<friendly message>

Request:
  <key>: <value actually sent>
  ...

Manifest params:
  <key>: <value the deployed manifest carries>
  ...

Raw error:
<SDK/HTTP error>
```

*First, compare the two blocks.* `Request:` and `Manifest params:` use identical snake_case key names, so they can be compared line by line. Suppose every value matches: the manifest values went through unchanged. Had any differed, the user would have typed override values into the form.

*Second, check the version.* The `m` key under `Manifest params:` holds a version tag such as `unified-1.0.0.11`. If the admin last uploaded something higher, this user is running a stale manifest and the investigation moves to caching.

*Third, read `Raw error:`,* which the debug command treats as the ground truth. Suppose it shows `invalid_client`, a 401 from Google. That means the `google_client_secret` is wrong for that `google_client_id`, and the admin verifies it in GCP Console → Credentials.

Other raw errors would point elsewhere. `Load failed (<host>)` means the network is blocked at the WebView layer and the firewall must allow that host. `STS AssumeRoleWithWebIdentity failed` points to AWS, where either the IAM OIDC provider is misconfigured or the role trust policy is wrong. An `HTTP 401/403` from a gateway means a bad token or a key the gateway rejected.